Priya, a freelance web developer, came back from two months away to find that some of her agent's add-ons no longer respond. She can't tell whether the fault is on her laptop or whether the projects behind them have changed.

The `check-my-stack` skill in the KitScout plugin, listed on the Claude Marketplace, is described for this problem. It checks the user's installed agent tools, meaning MCP servers and Claude Code plugins. It looks for those that fail to connect on the user's machine and for those that are archived, deprecated, renamed, abandoned or down, and it suggests replacements.

That list covers both of Priya's suspicions, a local connection failure and a change in the tool itself. KitScout's listing says it checks existing tools when the user asks, so with the plugin added she would ask for a check of her installed tools.